**Are there ready-made configs for the Anthropic Terraform provider that I can start from, or do I have to write everything from scratch?**

You can start from ready-made ones. The `examples` directory of the `anthropics/terraform-provider-anthropic` repository on GitHub holds complete configurations, each of which you can copy and run. They come in two groups. The Organization examples cover things like workspaces, members and service accounts, and the Claude Managed Agents examples cover things like agents, environments and memory stores. Four examples sit under `organization/` and six under `managed-agents/`. Keep in mind that the provider is in public beta, so breaking changes may require updates to a configuration you copy.